For Anthropic's Workload Identity Federation to treat SPIRE-issued JWT-SVIDs as ordinary OIDC tokens in `discovery` mode, something has to serve a discovery document at `/.well-known/openid-configuration` and expose the trust domain's JWT signing keys at a JWKS (JSON Web Key Set) endpoint. JWT-SVIDs are the signed JSON Web Tokens that SPIFFE workloads present to get Claude API access. The standalone component that serves both resources for a SPIRE trust domain is the SPIRE OIDC Discovery Provider.